**Why a new sign-in can end an older one in Claude Code**

A user of Claude for Government may be asked to run `/login` again in Claude Code (early access) right after signing in another time. If six of that person's sign-ins were already active, the seventh displaces one of them, and the one dropped is whichever is nearest its expiry. This behavior comes from the cap of six active Claude Code sign-ins per user.